**Finding an exact ID in a RAG pipeline**

Some questions sent to a retrieval-augmented generation (RAG) pipeline hinge on a precise term, for example the incident ID "INC-2023-Q4-011". Semantic search matches by meaning and might miss such a term. The solution taught in Anthropic's Claude with Google Cloud's Vertex AI course is to keep semantic search and pair it with lexical search, which matches exact terms, using a technique called BM25.